Judge calls are the model requests that an eval runner makes to grade a Claude app's outputs; the runner is the script that runs the app over test inputs. They get no exemption from matching the app's provider. Like the rest of the runner's code, they use the client class and model-ID format of whichever provider the app calls: the first-party Anthropic API, Claude Platform on AWS, Amazon Bedrock, Vertex AI or Foundry.